Podcast networks license a show-notes agent that fetches transcripts and looks up guests over many tool calls. One network hosts it on Microsoft Foundry (hosted on Azure), another on Amazon Bedrock, and both want producers to see a line about each step.

Progress updates fit: short notes that Claude writes between tool calls, shown on the Messages API with `thinking.display` set to `"updates"` and the beta `thinking-display-updates-2026-08-18`. Claude Opus 5.5 and Claude Sonnet 5.5 support the beta on every listed platform, so either model serves both networks.

These two platforms add little beyond that pair. Microsoft Foundry (hosted on Azure) adds only Claude Sonnet 5.6. Amazon Bedrock adds only Claude Fable 5.1, Claude Mythos 5.1 and Claude Fable 5. None of those additions appears on both lists, which leaves Claude Opus 5.5 and Claude Sonnet 5.5 as the shared choices.